**Q: So after February 16, 2027, Auto mode in Claude Desktop on 3P stops working altogether, right?**

No. What ends on that date, at 10 AM Pacific Time (18:00 UTC), is Claude Code's built-in safety check, which reviews actions in Auto mode when the model provider doesn't. Sessions that get the provider's review work as they did before.

The change affects actions that need a review and don't get one. Such an action either waits for a user's approval or doesn't run. To keep Auto mode working, confirm before the cutoff that your provider reviews actions for each model users can select, and update Claude Desktop to 19.9903.1 or later on every device.